**Anthropic's stated reason for reviewing its terms**

"Terms of Service Updates," Anthropic's Claude Help Center article on the Consumer Terms of Service changes effective April 15, 2024, opened with a statement of purpose. Anthropic said that it reviews its policies and terms to ensure it is providing the highest level of protection and clarity for its users. The summary of the key changes followed that statement.